**Pre-launch checklist for turning on server-side fallback**

Work through these items before shipping server-side fallback, the Claude Platform feature that has the API retry a refused request on another model and send back one response.

**1. Confirm the platform and beta status.** The feature is in beta and uses the header `server-side-fallback-2026-07-01`. It is offered on the Claude API and on Claude Models on Google Cloud (Anthropic managed).

**2. Confirm the model.** The supported IDs are `claude-sonnet-5-6`, `claude-sonnet-5-5`, `claude-opus-5-6`, `claude-opus-5-5`, `claude-opus-5`, `claude-mythos-5-2`, `claude-mythos-5-1`, `claude-fable-5-2`, `claude-fable-5-1` and `claude-fable-5`.

**3. Decide whether to name the fallback models.** Putting a list of models in the `fallbacks` field tells you ahead of time whose prices can appear on the bill. Assign an owner if you do this, because you maintain that list yourself from then on.

**4. Bound what each fallback model writes.** On an entry in `fallbacks`, set `max_tokens` or `output_config.effort` to cap that attempt's output.

**5. Choose a speed per entry.** Any attempt that runs in fast mode is charged under fast mode pricing. An entry with `speed` set to `null` runs at standard speed and standard prices.

**6. Check the follow-up requests.** Make sure the client includes `fallbacks` on later turns as well as the first. Sticky routing, which skips the first model on those turns, then spares you the cost of an attempt that is likely to be declined.

**7. Set expectations for those turns.** Fallback credit, the credit that the API applies to a fallback attempt, isn't granted on a turn that sticky routing served.